**Isn't it true that most screenplays sent around Hollywood never even get read? Is that the problem Jumpcut is going after?**

Yes, that matches how Anthropic's case study on Jumpcut frames it. Every year hundreds of thousands of screenplays compete for the attention of creative executives, agents, managers and talent. Analyzing a single script carefully takes hours, so many decision makers give priority to projects from established writers. The result, per the case study, is that most scripts go unread and novel ideas from new writers are less likely to be produced. Jumpcut's product ScriptSense, built on Claude, is meant to address this by reducing the time each script takes to analyze.